**Our firm works across several countries, mostly Italy and Luxembourg, with some UK matters. Which jurisdictions does the Aptus.AI - NextOS plugin reach, and how deeply?**

Depth varies by jurisdiction. According to its Claude marketplace listing, Aptus.AI - NextOS covers Italian and EU law in depth. Luxembourg is also covered in depth, but specifically for financial-market regulation. Beyond those, the listing says it includes legislation and regulatory sources from other jurisdictions, among them France, the UK, the US, San Marino, Hong Kong and Singapore. For your firm, that means in-depth coverage for Italy, in-depth coverage for Luxembourg financial-market rules, and legislation and regulatory sources for the UK. The listing points to a full list of sources at https://aptus.ai/en/enterprise/our-technology/#sources.